**When the exposure goes beyond one key**

Nadia, a cluster administrator, discovers that an unknown account could read the Secrets in the namespace where her company's Claude Code proxy runs. Her first idea is to swap the proxy's key and move on.

Claude Code's self-hosted Agent Proxy has two incident procedures, and the leaked-key response fits only when the Agent Proxy key alone may have leaked. If more may be exposed, such as the proxy's other files, its Kubernetes Secrets, or its cloud identity, Nadia follows the exposed Agent Proxy machine response instead.

That response treats everything the proxy had or saw as exposed. She cuts off the old proxy, rotates the credentials it could read, and sets up a new proxy with a new key, new certificate authorities, and a new cloud identity if it needs one. She reuses none of the old proxy's files or backups.